A help desk technician receives a wave of tickets after an app update: project managers who had already connected Microsoft 365 are being asked to sign in again. On some Windows PCs they also see a list of accounts to choose from.

Both effects trace to Claude Desktop v4.29.0 (2026-10-27) in third-party (3P) deployments. That release changed the Microsoft 365 connector to keep each saved sign-in per combination of `tenantId`, `clientId`, `azureCloud` and `continuousAccessEvaluation`. Because of this, connected users sign in again once after the update.

The account list has a separate condition. Where `microsoftAuthDefaultAccount` is `enabled` on Windows, users get the account picker from then on. The technician can tell people that the extra sign-in happens one time, while on those Windows setups the picker stays.